**Q: Long-running job on my MCP server. Any built-in way to report progress or push updates?**

Yes, both fall under utility features in the data layer of the Model Context Protocol (MCP). The data layer is the JSON-RPC 2.0 based exchange protocol that defines message structure and semantics between MCP clients and servers.

Utility features support additional capabilities like notifications for real-time updates and progress tracking for long-running operations. Progress tracking is the one that matches your long job, and notifications cover real-time updates. A notification can be used when no response is required. For specific implementation details, check the documentation of the MCP SDK for your programming language.